`Claude PR Steward stopped watching this pull request because your organization's PR Steward settings no longer cover it` points to a settings change in your Claude organization. An Owner or Claude Ship admin turned off PR Steward, the Claude Code feature for GitHub pull requests, or removed the repository or the author. Ask an Owner or Claude Ship admin to change the settings back. Once they have, add the `claude-pr-steward-watching` label or comment `@claude steward`.